Building an internal dashboard, a developer wants each row to show the settings that really take effect for Claude in a Slack channel or workspace, including those handed down from higher levels. Two Claude Tag endpoints in Anthropic's beta API, List Slack Channels and List Slack Workspaces, accept `include_inherited=true` for this:

```
GET /v1/organizations/claude_tag/slack_workspaces?include_inherited=true
```

Each item's `settings` then holds what applies in it. If a settings level could not be read, the request fails with 503 rather than resolve values against that level, so the dashboard should expect that status. Paging has a rule too: a `page` cursor resumes only a request that uses the same `include_inherited` value, so the developer cannot switch the flag on or off halfway through a listing.